A property manager has a lease that she and her tenant need to go over. She wants to see the pages on screen, mark a few clauses, add her initials and check each change as it appears. The view-pdf skill is made for this kind of work. It belongs to the pdf-viewer plugin in Anthropic's GitHub repository anthropics/knowledge-work-plugins. A skill here is a set of instructions that Claude follows, and this one gives Claude access to a local PDF server that renders documents in a live viewer. Inside that viewer, she and Claude can annotate, highlight, stamp, fill form fields, place signatures or initials and review the markup together. The feedback is visual and arrives in real time, so she sees each change on the document itself.